`anthropic.claude-mythos-5-1` and `anthropic.claude-mythos-5` select Claude Mythos 5.1 and Claude Mythos 5 on the `bedrock-mantle` endpoint of Claude in Amazon Bedrock. Both models are offered with limited availability, and their access status reads "Active (verification required)". They therefore differ from models such as Claude Fable 5.1 and Claude Haiku 4.5, which are open to all Amazon Bedrock customers.